A memory store on Amazon Bedrock is never mounted as a directory in the agent's sandbox. In Claude Managed Agents, memory stores (beta) hold information that persists across sessions, and on Bedrock the agent's route to that information is a set of memory tools that the service runs. Instructions for a Bedrock agent shouldn't point it to a sandbox folder for its memories.